**Q: I got one pull request merged in an MCP repo last week. Is that enough to become a Member?**

A single merge won't do it, though it helps. Member status in the Model Context Protocol project has four requirements:

- Several contributions to MCP, at least one of which is a merged pull request or an accepted contribution.
- Ongoing engagement across at least 2-3 months, as opposed to one-off contributions.
- Two-factor authentication turned on for your GitHub account.
- No objection from existing Members in the 7 days after your nomination.

Your merged pull request covers part of the first item, but you still need further contributions and the sustained participation. Sponsorship is also required, and since advancement is discretionary, the 2-3 months is only a minimum.